**Q: So I've got a folder of WAVs and a couple of MP3s that I'd love to play into a Zoom Video SDK session through a virtual mic. How do I get them into a shape it can send?**

Convert them to raw PCM (uncompressed audio samples) with FFmpeg. The Zoom plugin's "Send Raw Audio" example for Windows, in anthropics/knowledge-work-plugins, gives this command for WAV:

```cmd
ffmpeg -i input.wav -f s16le -ar 32000 -ac 1 output.pcm
```

For MP3, only the input name changes:

```cmd
ffmpeg -i input.mp3 -f s16le -ar 32000 -ac 1 output.pcm
```

Both produce 16-bit signed little-endian, mono audio at 32000 Hz, which is the format the virtual microphone needs. The resulting `.pcm` file can be passed to the example's `VirtualMic` class through `SetAudioFile`.